Sales that go uncounted are the target of a conversion tracking check that spans four services. Google Tag Manager, Google Analytics 4 (GA4), Meta Ads and Google Ads are examined together. The function appears under the heading "Catches uncounted sales" in the Claude marketplace, where it is one of the capabilities claimed by the advertising plugin Opus Growth.